The Transports Working Group of the Model Context Protocol (MCP) contributes to the MCP conformance suite without owning it. Its contribution consists of transport scenarios and transport requirements, which go to the Conformance Testing project. The maintainers of that project own the suite, and the working group coordinates with them. Ownership of the suite is listed explicitly as out of scope in the group's charter.